A grant writer at a food bank keeps last year's budget, the program statistics and the funder's guidelines in a Claude project. Whenever she needs a new document, she attaches the same files to the chat again, assuming Claude can read them but cannot work on them with code.

That step is unnecessary with code execution and file creation. Files in a project are accessible through Claude's computing environment, the sandbox where it runs code, and they remain in context at the same time. She can open a chat in the project and ask for a Word document that draws on the stored budget and statistics.

Because project files are within Claude's reach, instructions hidden in external files or websites could trick Claude into leaking them. Anthropic recommends monitoring Claude and stopping it if it uses or accesses data unexpectedly.